**Q: I'm building a plugin with the create-cowork-plugin skill and I've reached the point of writing the actual files. Is there a spec somewhere for what each piece should look like?**

Yes. The create-cowork-plugin skill, part of the cowork-plugin-management plugin in Anthropic's GitHub repository anthropics/knowledge-work-plugins, ships a reference file for this purpose:

```
cowork-plugin-management/skills/create-cowork-plugin/references/component-schemas.md
```

It provides detailed format specifications for every plugin component type, including skills, agents and hooks. For each of those three it states where the file lives and what format it uses, and it lists the frontmatter fields or events involved. The file says to reference it when implementing components in Phase 4.